**Need new OAuth tokens for a customer linked with offline access?**

Unlink the customer first, and then ask them to link again. Simply sending them back to approve the scopes they already granted won't produce tokens: the code exchange fails with `invalid_grant` and leaves the existing connection exactly as it was. This holds in Linked billing, the beta Claude Platform feature that bills Claude API requests to a customer's Claude organization, for connections whose scopes, old and new, are `billing:attribution offline_access`.